**How `/demand-draft` presents its materiality call**

The `/demand-draft` skill in the litigation-legal plugin (Anthropic's claude-for-legal repository) gives Claude a fixed form for raising materiality after a demand letter is drafted. It consists of the heuristic's result, a one-sentence reason and a yes/no default:

```
Materiality heuristic: [result]. [One-sentence reason.]
Create a tracked matter in `~/.claude/plugins/config/claude-for-legal/litigation-legal/matters/_log.yaml`? (default: [yes/no])
```

Deciding materiality is listed among the things the skill does not do. In its words, "The heuristic offers a default; the user's call is the record."